The algorithmic-art skill from Anthropic's anthropics/skills repository tells Claude how to handle what the user supplies. The user's input or instructions are to be taken into account and used as a foundation, but they should not constrain creative freedom. From that input Claude creates an algorithmic philosophy, meaning a generative aesthetic movement. The philosophy is then expressed in code as p5.js sketches that are 90% algorithmic generation and 10% essential parameters.